# Worked Example: Tracing a Failed Zoom API Test

The Zoom plugin for Claude, built by a partner and published in Anthropic's knowledge-work-plugins repository, includes a testing guide with two JavaScript tools that can be used together. The first is a test helper:

```javascript
async function testAPICall(name, fn) {
  console.log(`Testing: ${name}`);
  try {
    const result = await fn();
    console.log(`Pass: ${name}`);
    return result;
  } catch (error) {
    console.error(`Fail: ${name}:`, error.message);
    throw error;
  }
}
```

The second is a pair of axios interceptors, functions that the axios HTTP client runs on each request and response:

```javascript
const axios = require('axios');

// Log all requests
axios.interceptors.request.use(config => {
  console.log(`-> ${config.method.toUpperCase()} ${config.url}`);
  return config;
});

axios.interceptors.response.use(
  response => {
    console.log(`<- ${response.status} ${response.config.url}`);
    return response;
  },
  error => {
    console.error(`<- ${error.response?.status} ${error.config?.url}`);
    console.error('Error:', error.response?.data);
    throw error;
  }
);
```

Suppose a developer runs the guide's sample sequence, which passes `createMeeting`, then `getMeeting(meetingId)`, then `deleteMeeting(meetingId)` through the helper under the names "Create meeting," "Get meeting" and "Delete meeting." Assume those functions call the Zoom API through axios.

The first step succeeds. The console shows "Testing: Create meeting," an outgoing line with the uppercased method and URL, an incoming line with the status and URL, and "Pass: Create meeting." The helper returns the result.

Now imagine that the second step fails. After "Testing: Get meeting" and the request line, the interceptor's error handler prints the status and URL, then the error body from `error.response?.data`, and rethrows. The helper catches that error, logs "Fail: Get meeting:" with `error.message`, and throws it again. With nothing catching it between the awaited steps, the delete call is never reached.